Endpoint administrator Sofia supports a mixed fleet of laptops. Developers report that certain links now open Claude Code, and she wants to know where on each machine that association is stored.

Those are deep links, `claude-cli://` URLs for which Claude Code registers a handler with the operating system. Registration writes to user-level locations only:

| Platform | Handler location |
| - | - |
| macOS | `~/Applications/Claude Code URL Handler.app` |
| Linux | `claude-code-url-handler.desktop` under `$XDG_DATA_HOME/applications`, defaulting to `~/.local/share/applications` |
| Windows | `HKEY_CURRENT_USER\Software\Classes\claude-cli` |

On a Mac, Sofia looks in the user's own `~/Applications` folder. On Linux she looks for the `.desktop` file, and on Windows she checks the registry under the current user's key. The entry is written once the user sends something to an interactive `claude` session, or starts agent view (such as `claude agents`) in a trusted folder.